`/pacing` is a budget-tracking command in Windsor.ai for Social Ads, a plugin in the Claude marketplace made by Windsor.ai. It shows month-to-date ad spend against budget for every connected account, client or brand. Its output also identifies the ones that are projected to over-spend or under-spend.

```
/pacing
```